`depth` is a parameter of `client.beta.memory_stores.memories.list` in the Claude API Python SDK. It bounds the tree walk that happens when listing the memories in a Managed Agents memory store, a public-beta collection of text files that persists across sessions and is addressed by paths such as `/preferences/formatting.md`. It complements `path_prefix`: that parameter scopes which paths are listed, while `depth` limits how far the walk goes.